# Stop reasons in Claude responses on Amazon Bedrock

Each response that Claude returns through Amazon Bedrock carries a stop reason, a short string that records why the model stopped generating. Python code that holds the response in a variable named `response` reads it like this:

```python
response["stopReason"]
```

The value matters most to applications that give Claude tools. A tool is a function in the application that Claude can ask to have run. By inspecting the stop reason, the code learns whether Claude reached a natural finish or paused because it wants one of those tools.

Four values that a response can carry are listed below.

| Stop reason | What it means |
|---|---|
| `"tool_use"` | The model wants to call a tool. |
| `"end_turn"` | The model finished generating its response. |
| `"max_tokens"` | Generation hit the output limit. |
| `"stop_sequence"` | Claude encountered a stop sequence that the developer provided. |

The first two values form the contrast that drives a tool conversation. With `"tool_use"`, Claude is asking the application to act on its behalf. With `"end_turn"`, Claude has completed what it set out to write.

The other two describe generation that ended at a boundary. A response marked `"max_tokens"` ran into the cap on output length. A response marked `"stop_sequence"` ended because Claude came upon one of the sequences that the developer supplied as stopping points.

Note the spelling when writing code: the key on the Bedrock response is camel case (`stopReason`), while the values are lowercase words joined by underscores.